A practitioner report is the kind of evidence behind one claim about output-token prompting, the practice of prompting Claude to generate fewer output tokens. A single customer self-reported cutting output tokens by about 11% while quality stayed flat or went up. The figure was not produced by a benchmark measurement, and it should be cited with that label. A developer hoping for a similar result in a Claude app needs to test it on that app's own eval.